"We already know how to run a team," says Dana, who has led the same accounting group for nine years. Her staff get by on a loose sense of who owns what and a goal that nobody has put in writing. Now an AI agent is joining the month-end close, and she wonders whether anything needs to change.

Claude Academy's course "Building Effective Human-Agent Teams" speaks to her doubt. Clear roles, a written north star (the team's goal), the right information access, and trust all help teams that have no agents at all. Bringing agents onto a team raises the importance of each one.

So Dana isn't learning a foreign discipline. She is tightening familiar practices: giving every person and the agent a defined role, writing the goal down, making context accessible, and building trust in the agent over time.